`ApiKey` is the `AnthropicClient` property through which C# code injects a specific key for the Claude API. It is meant only for cases where a particular key is required, and the value should never be hardcoded. The example reads it from an environment variable and throws when the variable is missing. Once `ApiKey` is set, even to null, the Anthropic C# SDK client no longer reads an `ant auth login` profile.

```csharp
using Anthropic;

AnthropicClient client = new() {
    ApiKey = Environment.GetEnvironmentVariable("MY_API_KEY") ?? throw new Exception("MY_API_KEY is not set")
};
```